Sofia administers Claude for a publishing house and keeps mixing up the staging and production areas in the Anthropic Console. Her workaround has been writing "PROD" in capitals at the front of names, and she would prefer a visual cue such as red.

The Claude API's Create Workspace endpoint (`POST /v1/organizations/workspaces`, in the beta organization API) has an optional `display_color` parameter: a hex color code that represents the Workspace in the Anthropic Console. It has at most 7 characters and must match the pattern `^#[0-9A-Fa-f]{6}$`, meaning a `#` followed by exactly six hex digits in upper or lower case.

```json
{"name": "Production", "display_color": "#D32F2F"}
```

Values such as `red`, the three-digit `#F00`, or `D32F2F` without the `#` do not match the pattern.